The MCP Progressive Disclosure Working Group lists evangelizing standards as one of its goals. In practice this means inviting feedback from the developers and maintainers of large Model Context Protocol (MCP) servers and clients. The purpose is a migration away from bespoke implementations for organizing primitives such as Tools and Resources, and toward standardized extensions.